A developer improving a contract-drafting helper on the Claude API has three ideas: fix date handling, shorten greetings, and rename a tool. She ships all three in one eval round and the score rises. She cannot tell which edit helped or whether one of them hurt.

Each round of hill-climbing, the practice of iterating against a fixed eval, makes one change: one hypothesis about why cases fail, in one patch, kept or reverted whole. The patch may touch many places. If dates fail because the format is inconsistent, editing the system prompt, an example and a tool description together still counts as one change, since all the edits serve that hypothesis.

Her three ideas are unrelated, so they belong in separate rounds. The only time unrelated fixes get bundled is a breadth pass, which is meant for gaps each too small to measure alone.